The spend by project or tag page and the Spend Limits API each handle a need for which the Usage and Cost Analytics API's reports by project and project tag (beta, Claude Enterprise only) aren't the right choice. The page, at claude.ai/admin-settings/usage/projects, provides totals or a CSV file with no code, but only for the periods that it offers. The Spend Limits API sets a spend limit on each member.